Two requests that start four minutes apart are billed differently from two that start six minutes apart. In the first case, the later request reads the earlier prompt from cache and writes only what remains; in the second, it writes everything, just as an attempt's opening request does. This follows from a 5-minute cache lifetime and a breakpoint ending each request, the assumptions behind the costs in Anthropic's elapsed-time experiments. Those costs cover model tokens only, at Claude Opus 5.5 list prices.